The author of an internal agent tool uses a sandboxing library and cannot control where teammates install it. She wants a way to find out when someone has put it where sandboxed code could tamper with it. Anthropic Sandbox Runtime (srt), usable as both a CLI tool and a library, reports this case. Its `checkDependencies()` function returns a warning when the package copy is placed where a sandboxed command can rewrite it, as with `<project>/node_modules/` in a writable project. The warning is also logged under `SRT_DEBUG`. It matters because the next `srt` run from such a copy would execute the rewritten code unsandboxed. Her tool can surface the returned warning, and the remedy is to install srt outside every allowed write path.